**Migration plan: moving Agent Skills from a shared drive into Git**

Our custom Agent Skills currently sit in a shared drive, and different people have uploaded copies to the Claude API, to claude.ai and to Claude Code. The copies have drifted apart, because these three surfaces never exchange custom Skills. An API upload is not visible on claude.ai or in Claude Code, and a Skill added in either of those is not visible to the API. Each one is uploaded to and managed separately.

**Phase 1: one folder per Skill.** A Skill is already a directory containing `SKILL.md` and any bundled files, so it becomes a Git-tracked folder without restructuring. Where copies disagree, the team chooses one and commits it.

**Phase 2: changes by pull request.** Git gives us a history of every edit, code review through pull requests, and the ability to roll back. From this point the repository is the single source of truth.

**Phase 3: integrity controls.** We turn on signed commits in the repository to establish provenance. After a Skill passes review, we compute its checksum, and we verify that checksum when the Skill is deployed.

**Phase 4: our own synchronization.** No built-in sync connects the surfaces, so keeping them consistent is a process that we have to implement. For each Skill, we list the surfaces that use it and repeat the upload from Git on each one whenever the Skill changes.

**Done when** every surface holds the reviewed contents of the repository folder and the shared drive is retired.